**Docker Compose: passing a cloud credential to the server**

Docker Compose installs of self-hosted Claude Managed Agents deliver a cloud provider's credential piece by piece: each variable and each file has to be passed to the server. For a Microsoft Entra ID service principal, that means `AZURE_TENANT_ID`, `AZURE_CLIENT_ID`, and `AZURE_CLIENT_SECRET`. If passing them changes `.env` or `docker-compose.yml`, run `docker compose up -d`, because a restart doesn't reread those two files.